Schemas, database access patterns, API handlers and UI forms are all generated by the coding agent in Anthropic's archived re:Invent 2025 demo from a single set of entity definitions, which is why the template asks for thoroughness there. Each entity needs its fields named and typed, marked as required or optional, and accompanied by relationships, defaults and validation rules. Authors write these in the `core_data_entities` element of `BUILD_PLAN_TEMPLATE.md` in the riv2025-long-horizon-coding-agent-demo repository.